The `openshell-sandbox` skill, which guides setup of NVIDIA OpenShell for Claude Managed Agents, gives Claude two ground rules about secrets and installation. Claude must never print the environment key or a session token, and it asks the user to paste the key into `.env` themselves. Claude must also ask before installing anything. The reason for the second rule is that the OpenShell installer adds a system package and starts a service.